Asking an LLM "who are our active customers?" or "show shifts for next week" in natural wording is the kind of use that one Claude marketplace plugin supports for Celayix workforce management data. It works by linking the LLM to an MCP server that is hosted, the Celayix MCP server. The plugin providing this link is named Celayix.